**Design note: where a change lands in a Claude Code request**

Claude Code orders each request in three layers: the system prompt (core instructions and tool definitions), project context (CLAUDE.md, auto memory, unscoped rules), and the conversation. Prompt caching matches the start of the request exactly, so a change recomputes everything that follows it. Three features show how the position of a change sets its cost.

*Appending at the end.* A plugin's skills, commands, agents, hooks, monitors and themes are added after the existing conversation. Nothing earlier moves, so enabling or disabling these components never invalidates the cache, and the next request pays only for the appended content. Other plugin component types, such as MCP servers, follow their own rules.

*Leaving the request alone.* Allow rules, ask rules and scoped deny rules such as `Bash(rm *)` are checked at the moment Claude attempts a call. They don't alter which tools Claude sees, so the cached prefix is untouched. A deny rule blocks an entire tool only when it matches in the tool-name position: a bare name, the equivalent `Bash(*)` form, or a glob such as `"*"`, or `"mcp__*"` for MCP tools only. Such a rule invalidates the cache when tool search is unavailable or disabled.

*Replacing the history.* Compaction, whether by `/compact` or automatic, swaps the messages for a summary and invalidates the conversation layer. Project context is cached together with the conversation, so it is reloaded from disk and rebuilt even when its files are unchanged. The system prompt layer is read from the cache if the conversation's prompt is current. When it is out of date, as after resuming the conversation, Claude Code moves to the current prompt and rebuilds that layer once.